A meal-planning app already starts Claude Managed Agents sessions from Python with `sessions.create`. Its developer now wants the recipe-checking agent to run every Friday evening without a person, and he wonders whether the agent and environment must be described in some new format.

They don't. A scheduled deployment, which creates a session on each firing of a cron schedule, has `agent` and `environment_id` as required fields, and both take the same shapes as in `sessions.create`. He can pass the values he already uses:

```python
deployment = client.beta.deployments.create(
    name="Friday recipe check",
    agent=agent.id,
    environment_id=environment.id,
    async_tools={"type": "enabled"},
    initial_events=[
        {
            "type": "user.message",
            "content": [{"type": "text", "text": "Check this week's recipes."}],
        },
    ],
    schedule={
        "type": "cron",
        "expression": "0 20 * * 5",
        "timezone": "America/New_York",
    },
)
```

Deployments require the `managed-agents-2026-04-01` beta header, which the Python SDK sets automatically for this call.